**Q: Estimator here. My understanding is that Claude for Manufacturing shows me our commercial rates and gets my okay before it stores them. Correct?**

That's right. Commercial rates are group 10, the last group of the plugin's `onboarding` interview. The skill has Claude ask for the rates, show them to you once so that you can say yes, and then save them as confirmed in the plant profile, the record where onboarding keeps the plant's configuration. There is one condition: rates are saved there unless they are set in the environment. Like any other group in the interview, this one can be deferred, in which case it goes on the gaps list with the affected skills named.